Quality is not always the number being moved when a Claude-powered app is hill-climbed, meaning changed and rerun against a fixed eval. Often the aim is lower cost or latency while quality holds, and then the round that tops the report's headline metric may not be the winner. The loop therefore writes down its target metric or perf field, the direction to move it, and the metrics that must hold. That record is the `goal` field of `_state.json`, and the `best` entry is selected against it.